`anthropic_external_key`, the Anthropic Terraform provider's resource for an organization's CMEK external key config, supports import through the `terraform import` command. The command takes the resource address, here `anthropic_external_key.example_external_key`, followed by the ID of the existing external key in place of the `<external_key_id>` placeholder.

```shell
terraform import anthropic_external_key.example_external_key '<external_key_id>'
```